**Questions developers ask about the current Claude lineup**

*Which model is the latest in each line?*
For Fable it is Claude Fable 5.2, for Opus it is Claude Opus 5.6, for Sonnet it is Claude Sonnet 5.6, and for Haiku it is Claude Haiku 5.5. Most workloads start with Claude Opus 5.6.

*Can I swap in a newer model without reviewing my code?*
Review it first. All four of these models come with breaking changes. Claude Opus 5.6, Claude Sonnet 5.6 and Claude Haiku 5.5 also have documented behavior differences, which are worth reading about alongside the breaking changes. Before moving existing code to Claude Opus 5.6 or Claude Fable 5.2, check the migration guide for that model. Organizations that have a zero data retention (ZDR) arrangement should also check that model's data retention requirements before using it.

*What is each one a good starting point for?*
Claude Fable 5.2 suits work needing the highest available capability. Claude Opus 5.6 suits complex agentic coding and enterprise work. Claude Sonnet 5.6 offers speed and capability for well-scoped coding, agent and enterprise workloads. Claude Haiku 5.5 offers the lowest latency and price.

*Must an application settle on one of them?*
No. Claude Platform applications can follow a multimodel strategy, which puts a lower-cost Claude model and a frontier model to work together instead of sending everything to a single model. Each model you add brings its own breaking changes to check.